**A tool call that lasts longer than its conversation's thread**

Minutes can pass between the start of an async tool call and its late result, the result that an application delivers to the Claude Messages API in a later request. A message thread may not survive that long, because threads are short-lived. Delivering the late result to a thread that the call has outlived produces a 404 error. Estimate how often this would occur: if it would hit most of your late results, the conversation should be sent with no `thread` at all.